Time Entry Creation, Time Approval Review, Benefits Portfolio Monitor, Absence Management Advisor and Payroll Clarity Readiness make up the Workforce tasks in the NetSuite SuiteSkills plugin from the Claude marketplace. One skill handles this group, and it tells Claude to select the runbook that matches. Among the plugin's five included skills, this is the one named `netsuite-suiteskills-workforce`.